Code that fills a tool's description with a live listing produces different text whenever the listing changes, even though nobody meant to edit the tool. Tokens that refresh, dates and version strings behave the same way. To Claude API models with preserved thinking, such as Claude Haiku 5.5 or Claude Mythos 5.2, this is a changed tool set, and earlier reasoning no longer matches its record. Description and schema text in `tools` must therefore stay identical from the conversation's first request to its last.